**Decision guide: matching your questions to Anthropic's December 2026 roadmap webinar**

Anthropic announced "Claude Rearview Roadmap Review: December 2026" as a live look back, led by its product team, at what had shipped for Claude. It was scheduled for December 17, 2026, 1:00 to 2:00 PM PT. The announced agenda lines up with several questions that an admin planning a Claude rollout might have.

**If the question is what to enable:** the session was to identify which recent launches are ready to turn on, along with the admin settings that come with them.

**If the question is what is different now:** Anthropic said that the webinar would go through changes in three areas, namely Claude apps, enterprise controls and the Claude Platform.

**If the question is who is affected:** the product team planned to explain what each change means for an organization's admins and for its users.

**If you want to watch something working:** the hour was to include a live demo that follows one launch from end to end. The full demo was announced for one launch.

**If you need configuration instructions afterward:** attendees were to be told where to find setup guides for everything the session covered.

**If your question fits none of these:** the format set aside 15 minutes of the hour for open Q&A.